A dog groomer running a one-person shop asks whether federal income tax should be figured on her entire profit or on some smaller amount. In the quarterly estimate example from tax-season-organizer, a skill in Anthropic's Small Business plugin, the amount is smaller, because half of the self-employment tax is deductible.

The example subtracts that half from annualized net profit to get adjusted net income. It then multiplies adjusted net income by an assumed federal bracket to estimate federal income tax. Self-employment tax in the example is USD 20,064, so the deductible half is USD 10,032:

```
Adjusted net: USD 142,000 − USD 10,032 = USD 131,968
Federal tax:  USD 131,968 × 22%     = USD 29,033
```

Order matters for the groomer's own figures: self-employment tax has to be worked out first. The 22% bracket is an assumption that the example flags for an accountant to confirm.